A request that touches both a workbook and a presentation does not require the user to move between windows: Claude does the switching itself, reading and editing through the Claude add-ins for Excel, PowerPoint, Word, and Outlook. The user must first have the relevant files and add-ins open with the feature turned on, because creating, opening, closing, or switching files directly is beyond what Claude can do there. This automatic coordination over open files and email threads is how cross-app mode works in Claude for Microsoft 365.